While building a tool that drafts museum exhibit guides, a developer writes startup code that sends a graded task with its pass criteria and also a chat line saying "please begin", assuming the agent needs a nudge.

That second event should go. A Claude Managed Agents session, one run of an agent, is kicked off with either `user.define_outcome` or `user.message`, never both. `user.define_outcome` suits one checkable deliverable: the harness grades each iteration against a rubric (the pass criteria) and the agent revises until it passes. `user.message` is a plain instruction. A guide is one deliverable, so in the TypeScript SDK's beta namespace the outcome is sent alone:

```typescript
await client.beta.sessions.events.send(session.id, {
  events: [{
    type: "user.define_outcome",
    description: "Write the exhibit guide as guide.md",
    rubric: { type: "text", content: "- No placeholder text, TODOs, or empty sections remain" },
  }],
});
```